**Which Zoom bots need join retries**

Retry logic is needed when a bot cannot enter a Zoom meeting until a particular person is there. The Zoom plugin's Meeting SDK Bot (Linux) guide says this holds for the Meeting SDK bot, whose owner (the user holding the OBF, or "on behalf of", token) must be present. A webhook-based design that depends on no participant has no place for such retries, and in the guide's comparison that design is the RTMS bot.